A small team writes the back-office tooling for its telemetry analytics product in Rust. They want a utility that registers their Google Cloud bucket with Claude Platform, but the organization-management methods seem to be missing from the SDK that they installed.

In the Anthropic Rust SDK, the Admin API methods have to be turned on with a Cargo feature named `admin`:

```bash
cargo add anthropic --features admin
```

The team needs those methods to script customer-owned storage, part of Enterprise Frontier Safeguards (EFS, in beta), which keeps a workspace's Sealed Safety Data in a bucket in your own cloud account. With the feature on, they set `ANTHROPIC_AUTH_TOKEN` to an access token with the `org:admin` scope, from an account that has the admin role. They also unset `ANTHROPIC_API_KEY`, because the Rust SDK sends the API key when both variables are set.